The pairing of `time_bucket_width` with `order_by=time` makes Claude's Usage and Cost Analytics API (beta) return rows one time bucket after another. The newest bucket leads unless the request includes `order=asc`, which starts from the oldest. Rows that share a bucket are listed largest first. This Python SDK request gives hourly usage by model, most recent hour first:

```python
import anthropic

client = anthropic.Anthropic()

rows = client.beta.organization.analytics.usage.list(
    starting_at="2026-09-01T00:00:00Z",
    ending_at="2026-09-02T00:00:00Z",
    time_bucket_width="1h",
    order_by="time",
    group_by=["model"],
)
```